**Q: We've run Data Studio reports for years, and one now shows old numbers, loads slowly and sometimes hits quota limits. Does the Data Studio Skills - Automations.app plugin treat those as in scope, and how does it narrow down the cause?**

All three symptoms are in scope for `data-studio-freshness-and-performance`, a skill in the Data Studio Skills - Automations.app plugin on the Claude marketplace. Its listing describes it as diagnosing reports that are stale, slow, or quota-limited. The method is to isolate four possible causes from one another: source lag (a delay in the underlying data), caching, query cost, and chart load.